A developer who prefers building tools from source can get the Anthropic CLI with Go, provided the toolchain is version 1.26.11 or newer:

```sh
go install github.com/anthropics/anthropic-cli/v2/cmd/ant@latest
```

Someone on macOS who manages packages with Homebrew can use the `anthropics/tap` tap instead:

```sh
brew install anthropics/tap/ant
```

Either command installs `ant`, which exposes Claude API resources as shell subcommands.